**I already wrap my agent as a regular MCP tool and it mostly works. Why does the Model Context Protocol need a whole group for agents?**

Wrapping an agent as an ordinary tool is one of the two typical approaches today, according to the charter of the MCP Agents Interest Group. The other is a framework-specific integration. The charter notes that these approaches leave four things to ad hoc conventions: durable execution, capability discovery, delegation, and multi-turn interaction. The Agents Interest Group exists to make interactions with agent-backed systems interoperable over MCP, and it evaluates which of the remaining gaps actually require support in the protocol.